**Sorting customers before a move to per-customer tokens**

Before you switch a Claude Platform OAuth (beta) app to billing each Linked billing customer with that customer's own OAuth access token, find out who has one. Not everyone does. Any customer whose approval covered the deprecated scope and nothing else was never given an access token for themselves. A plan that assumes "linked" always means "has a bearer token for the `Authorization` header" breaks for this group.